**Which field to read for the ID of a deleted External Key**

Code that deletes an external key config in the Claude API and needs the deleted key's ID should read `external_key_id` from the response to this call:

```
DELETE /v1/organizations/external_keys/{external_key_id}
```

A second string field carries the same ID, and the two values never differ. That second field is `id`, which is marked deprecated on the `ExternalKeyDeleteResponse` object in favor of `external_key_id`.